**Q: I've been burned before by assistants making up technical details. Does the Microsoft Docs plugin for Claude claim to do anything about that?**

It does. According to its listing in the Claude plugin marketplace, the Microsoft Docs plugin helps prevent hallucinations, meaning invented details presented as fact, by grounding Claude's responses in first-party Microsoft content. That content is the official documentation on learn.microsoft.com, and the listing says the connection provides accurate, up-to-date technical information. The listing's wording is "helps prevent hallucinations", and the mechanism it gives is that Claude's answers rest on material Microsoft itself has published.